**`LSP server <name> failed to start: <reason>`**

`LSP server <name> failed to start: <reason>` is the line that `claude --debug` logs when the language server for a Claude Code code intelligence plugin doesn't start. The same failure appears with its reason on the **Errors** tab of the `/plugin` panel. One example of a reason is `Executable not found in $PATH: "<binary>"`, where `<binary>` stands for the language server's command name.